Before putting away any helper agent, an esports tournament organizer's app always sent a stop signal first, even to helpers that were merely waiting for a referee to approve a bracket change. The developer wondered whether that step was needed every time.

In a Claude Managed Agents (beta) multiagent session, archiving a thread requires that it be idle, and `requires_action`, the state of a thread parked on a pending tool call, counts as idle. The helper waiting on the referee can be archived directly. Only a thread that is running needs a `user.interrupt` first, and that event should carry the thread's `session_thread_id`, because without it every non-archived thread is interrupted, the primary included.

One kind of thread is excluded: a thread that belongs to a dynamic workflow run cannot be archived while its run is open.